**Q: What happens when the email-agent demo's finance listener gets a newsletter, or just isn't sure whether a message is a receipt?**

It stops without changing anything. The Finance Email Tracker, an example TypeScript listener in the UI State and Components Specification of the email-agent demo (anthropics/claude-agent-sdk-demos), checks the AI classification returned by `context.callAgent` before doing other work:

```typescript
if (!classification.isFinancial || classification.confidence < 0.7) {
  return {
    executed: false,
    reason: `Not a financial email (confidence: ${classification.confidence})`
  };
}
```

Either condition triggers the exit: `isFinancial` is false, or `confidence` is below 0.7. A score of exactly 0.7 passes that check. Because the return comes before any `uiState` or `addLabel` call, the persistent dashboard state and the email's labels stay untouched, and the `reason` records the confidence value.